To speed up a travel app's visa-and-entry helper, which runs on the Claude API, a developer told Claude to answer in a single line: "Visa needed: yes or no." Responses became much quicker, and he is ready to ship. A colleague then spots an answer that says "no" but omits a condition on the length of stay.

An output shape, the form that a prompt imposes on Claude's answer, lowers latency by removing tokens. It can also remove content that the task needs, and a stopwatch does not reveal that loss. The shape should be validated on an eval, a set of test cases scored for quality. The developer runs the old prompt and the one-line shape over the same traveller questions and compares quality alongside seconds. If conditions go missing, he adds a line for them to the shape and runs the eval again.